**Five kinds of token in organization analytics**

Tokens fall into five named kinds in the beta organization Analytics API of the Claude platform. One name refers to output, `"output_tokens"`. The other four end in `input_tokens`: `"uncached_input_tokens"`, `"cache_read_input_tokens"`, `"cache_creation.ephemeral_5m_input_tokens"` and `"cache_creation.ephemeral_1h_input_tokens"`. Only the two cache creation values contain a dot. The type that lists these five strings, and no others, is `BetaAnalyticsTokenType`.